Dev administers a gateway that hands managed settings to his company's Claude Code users. He plans to turn on `sandbox.autoAllowBashIfSandboxed` centrally and has drafted an announcement saying that developers will notice nothing when the change rolls out.

The announcement needs a correction. Claude Code 2.1.353 (December 18, 2026) began asking for approval when a gateway's managed settings turn on `sandbox.autoAllowBashIfSandboxed`. Since that release, the setting arriving from a gateway triggers an approval request and isn't a silent change.

Dev should tell developers to expect that request and explain why he enabled the setting, so that they can recognize it. Anyone unsure which release they have can check with:

```bash
claude --version
```